The maker of a chemistry tutoring app treats every declined Claude API request the same way: one generic apology on screen. She would like to respond differently depending on the kind of decline, and she has started sorting her logs by hand into home-made buckets.

Her buckets duplicate something Claude Platform already provides. A refusal, the platform's term for a declined request, has a refusal category that takes one of several values. The "Refusal categories" page in the refusals-and-fallback reference answers three questions about each value: what it covers, which models return it, and how to handle it.

She can look up which values the models in her app return, then give each value its own branch based on the handling described there. The address is https://platform.claude.com/docs/en/build-with-claude/refusals-and-fallback/reference/categories.